A customer has sent over its own contract terms for handling personal data, and the privacy counsel at a business software vendor wants to see where they depart from what his team normally accepts. Checking each clause by hand against the team's positions is slow.

In the privacy-legal plugin from Anthropic's claude-for-legal repository, this job belongs to the DPA review command. A DPA is a data processing agreement.

```
/privacy-legal:dpa-review
```

The command reviews the agreement against the team's playbook, the record of negotiating positions kept in the plugin's practice profile. It auto-detects whether the company is the processor or the controller in the agreement, and it flags deviations from the team's positions. The distinction matters because the playbook holds separate positions for customer DPAs, where the company is processor, and vendor DPAs, where it is controller. Like every output of the plugin, the review is a draft for attorney review.